The Development Partner Program's Claude Code data sharing ends for a whole organization when Human Review is turned off. Enterprise Frontier Safeguards (EFS) triggers exactly that: enabling it for a Claude Platform workspace turns off Anthropic Human Review, the Anthropic team's review of what safety monitoring finds. A single EFS workspace is enough, and the effect isn't limited to that workspace.